An agency developer, Lucía, serves two clients. One has a Vue app, and the other has a plain HTML site with ordinary stylesheets. She is wary of any design tool whose output fits only one framework, because she would then rebuild each screen by hand.

The Claude marketplace listing for the Subframe plugin says a coding agent, an AI tool that writes code, can implement Subframe designs in the user's codebase in any frontend stack. It names React, Vue and plain HTML as examples, and says styling can be done with Tailwind or CSS. Both of Lucía's clients are covered: a design could be implemented in Vue for the first and in plain HTML styled with CSS for the second. She would design in Subframe, which requires an account, and have the coding agent implement the result.